A freight-ferry operator's platform team wants its deploy job to lock manual edits to Claude's Slack settings, apply new values, and log whether the lock held. They search for a call to flip the lock and another to report it.

Neither call exists. The lock is Claude Tag read-only mode, an organization setting that makes claude.ai and Slack refuse most manual Claude Tag changes, and claude.ai is the only place it is controlled. No Claude Tag API endpoint reads its state or changes it.

The team hands that step to an organization owner, who opens the **Advanced** tab of Claude Tag's **Slack** page at https://claude.ai/admin-settings/claude-tag/channels/slack?scopeTab=advanced and turns on **API / Terraform read-only mode**. Checking the mode and turning it off happen on the same tab, also by an owner. The Claude Tag API is a beta for Claude Enterprise organizations only.